A finance associate knows her company has funds in a DeFi protocol, yet her request for current holdings returns nothing. She supplied the wallet address and the chain, which were the only required inputs. The missing piece is the `application` parameter of the TRES `getStatelessWalletsPositions` GraphQL query, which filters by protocol.

The `tres-asset-balance-validation` skill in the TRES Finance plugin for Claude Code lists `application` as "Optional but recommended", but it warns that the query returns empty results without this filter and says to always specify it. The example values it gives are `"aave-v3"`, `"verse"`, `"lido"`, `"merkl"`, `"uniswap-v4"`, `"sablier"`, `"ethena"`, `"stakewise"`, `"quickswap"`, `"steer"`, `"yieldnest"` and `"morphoblue"`. She should add the one for her protocol, for example `application: "lido"`.